A developer writing an agent for a Claude Code plugin may want either a prompt template for generating the agent with AI assistance or finished agents to study. The template is `agent-creation-prompt.md`, and the complete agents covering different use cases are in `complete-agent-examples.md`. Both files sit under `examples/` in the agent-development skill, which belongs to the plugin-dev toolkit published in the anthropics/claude-plugins-official repository on GitHub.